Servers and sandboxes run under matching pod security labels when self-hosted Claude Managed Agents is installed on Kubernetes. Each namespace is labeled by hand with `kubectl` before its Helm chart is installed, setting `enforce` to `restricted` and `enforce-version` to `latest`. For the namespace that holds the dispatcher and sandbox pods, the command is:

```bash
kubectl label namespace cma pod-security.kubernetes.io/enforce=restricted pod-security.kubernetes.io/enforce-version=latest
```

Swapping `cma` for `cma-server` gives the command for the servers' namespace.